Claude for Microsoft 365 is the set of Claude add-ins for Excel, PowerPoint, Word and Outlook, in the desktop or web apps. The Compliance API (Claude Enterprise only) returns their sessions from the local session endpoints, with the product identifier `product_surface` set to `office_agents/excel`, `office_agents/powerpoint`, `office_agents/word` or `office_agents/outlook`. The Google add-ins, whose coverage is in beta, use the same endpoints with `office_agents/google_docs`, `office_agents/google_sheets` or `office_agents/google_slides`. Plain `office_agents` names no app and may come from either group.